REVIEW.md in anthropics/anthropic-sdk-java has two repository-specific rules about HTTP handling, both at the Important level. One covers an `HttpResponse` that a client, backend or interceptor neither returns nor closes on a path that retries or throws. The other covers a request or response body that code reads and then also sends or returns, with no call to this method first:

```java
buffered()
```